Posts for Instagram, TikTok, LinkedIn, X and Facebook can be drafted, scheduled and published by an autonomous AI marketing agent that Claude reaches through a marketplace plugin. Social media is one of the areas that the plugin's listing describes, next to paid ads, search engine optimization and analytics. The plugin's name in the Claude marketplace is Helena by Enrich Labs.